# Code review: a `gatewayInternalNetworks` list for Claude Code

This managed setting (Claude Code v2.1.268 or later) names the public IPv4 blocks that an organization owns and uses internally, so that `/login` can accept a Claude apps gateway inside one of them. The proposed value:

```json
{
  "gatewayInternalNetworks": [
    "10.20.0.0/16",
    "203.0.113.0/24",
    "198.18.0.0/15",
    "240.0.0.0/8",
    "240.10.0.0/16"
  ]
}
```

**Length.** Five entries is one over the maximum of four blocks.

**`10.20.0.0/16`.** Remove it. Entries may not overlap private space: `10.0.0.0/8`, `172.16.0.0/12`, `192.168.0.0/16`, `127.0.0.0/8`, `169.254.0.0/16` or `100.64.0.0/10`. `/login` accepts gateways there with no key at all.

**`203.0.113.0/24`.** This is a documentation range and is refused, as are `192.0.2.0/24` and `198.51.100.0/24`.

**`198.18.0.0/15`.** VPN and NAT64 clients hold this range and `192.0.0.0/24` as local addresses, so both are off limits. The reserved ranges `0.0.0.0/8` and `192.88.99.0/24` and multicast `224.0.0.0/4` are barred too.

**The two `240` entries.** Either is valid alone: blocks inside `240.0.0.0/4` are permitted, and each is written as a first address with a prefix between `/8` and `/32`. The second lies inside the first, though, and no two blocks may overlap. Moving one into `managed-settings.d/` wouldn't help, because drop-in files merge with `managed-settings.json` into one list under the same limits.

The revised value keeps the narrower block:

```json
{
  "gatewayInternalNetworks": ["240.10.0.0/16"]
}
```

**Rollout.** Claude Code validates the list at `/login` before contacting any gateway. A single bad entry, or a value that isn't a list of strings, blocks new gateway sign-ins on that machine. Test on one machine first.